Moving a Claude integration to Microsoft Foundry raises two checks if it loads Skills. The deployment must be of the Hosted on Anthropic kind, and the code must not rely on `GET /v1/skills/{skill_id}/versions/{version}/content`, because Foundry does not support that endpoint for downloading a skill version. Within those limits the feature is stable on Foundry, the same status that Agent Skills hold on Claude Platform on AWS, Claude Models on Google Cloud (Anthropic managed), and the Claude API.